A department coordinator liked how Claude mapped her fall accounting syllabus as a dependency graph, with weeks tagged locked, moderate or flexible and a panel for each topic. A different course is coming in spring, and her workaround so far is saving old prompts in a notes file. To reuse the dependency-map format for another course, such as next semester's, she can ask Claude to turn it into a skill. In the conversation where the map was made, she writes something like, "Turn this syllabus map format into a skill so I can reuse it next semester." She will still need the new course's syllabus as context, and a topic list with week numbers is enough.